`DNS lookup failed` and its companion message `upstream connection failed` appear in the proxy log of an MCP tunnel in Claude Enterprise, and both call for the same set of checks. Run those checks from the proxy's own pod or container. Confirm that the host and port in the route are right, that DNS works from there, and that no firewall or network policy blocks the path. On a Helm install with the chart's egress policy on, the MCP server also has to be listed in `networkPolicy.egress.mcpServers`.